**Opening one host without unblocking the rest**

A credential needs a host, and a block entry among a Bundle's domain entries covers it. First confirm that lifting the block does no harm in any place where that Bundle applies. Rewrite the entry with just the hosts that still need blocking, swapping out a wildcard that catches yours; with nothing left to block, remove the entry. claude.ai is the fallback if the API rejects the edit. These steps address `credential_host_restricted`, the `400` error on credential requests in the Claude Tag API, a beta for Claude Enterprise organizations.